# Lecture notes: what decides the outcome of a titles request

Thinking titles, a beta option of the Claude Messages API, stream short status lines during reasoning. Four conditions determine what a request with `thinking.display` set to `"titles"` receives.

**1. The request.** Omitting the `thinking-display-titles-2026-12-01` beta header produces a 400 error. A request that cannot get titles, such as one that does not stream, has the value treated as `"omitted"`.

**2. The model.** Claude 4 and later models support titles, under adaptive thinking or extended thinking:

- Fable: `claude-fable-5-2`, `claude-fable-5-1`, `claude-fable-5`
- Mythos: `claude-mythos-5-2`, `claude-mythos-5-1`, `claude-mythos-5`, `claude-mythos-preview`
- Opus: `claude-opus-5-6`, `claude-opus-5-5`, `claude-opus-5`, `claude-opus-4-8`, `claude-opus-4-7`, `claude-opus-4-6`, `claude-opus-4-5-20251101`
- Sonnet: `claude-sonnet-5-6`, `claude-sonnet-5-5`, `claude-sonnet-5`, `claude-sonnet-4-6`
- Haiku: `claude-haiku-5-5`, `claude-haiku-4-5-20251001`

**3. The platform.** The beta runs on the Claude API, Amazon Bedrock, Claude Platform on AWS, Microsoft Foundry, and Claude Models on Google Cloud, whether Anthropic managed or Google managed. Bedrock's `bedrock-runtime` endpoint offers it too, with a caveat: Claude 4.6 and earlier models there might refuse the header with a 400 error. The remedy is to omit the header and pick another display value.

**4. The organization.** Titles are not eligible for HIPAA readiness. When an organization is HIPAA-enabled, every request that carries the titles header gets a 400 error, so the header stays off and `display` takes some value other than `"titles"`. Zero data retention is a separate matter: titles are eligible for it, with restrictions applying to Covered Models.

A 400 error can therefore mean that the header is missing or that it should not have been sent.